**Doesn't choosing my bucket and clicking save redirect the EFS data right away? I wanted to replay yesterday's real prompts as a trial.**

Not necessarily right away, so leave those prompts out for now. With Enterprise Frontier Safeguards (EFS, in beta) on Claude Models on Google Cloud (Anthropic managed), your bucket selection has to take effect first. Until it does, Sealed Safety Data, the data meant for the bucket you picked under **Sealed Safety Data storage**, might go to Anthropic-managed storage. That holds even for an organization with a Legacy Zero Data Retention (ZDR) arrangement.

During that window, the workspace should receive only test requests that contain no sensitive data, so write throwaway prompts for the trial.